Freight brokers use a chat agent that requests quotes from several carriers, and some carriers take minutes to reply. While a quote is pending, a broker asks about a different shipment and hears nothing. The developer considered faking an instant "pending" result and delivering the real quote later as a user message.

Async tools in Claude Managed Agents (beta) make that trick unnecessary. With `async_tools` set, the agent keeps working and keeps answering messages while slow tool calls run. The option is given when the session is created, through `POST /v1/sessions`.

The client's part is to answer each call as its event arrives. A session streams events to the client, and the client sends user messages and tool results in, so the broker app reacts to every carrier-quote call on that stream and returns its result to the session.